**Empty and missing `user` messages after an async tool cleanup**

Two leftovers need attention while editing a Claude Messages API conversation so that each async tool call has a single final result. A `user` message may end up with no content, and it has to be deleted. The `messages` array may then finish on Claude's response, in which case a new `user` message goes after it. Both situations arise from the step that takes out results sent after a call's earlier result, which are called late results.